A sentinel, in a Claude API bash tool session, is a unique line printed after each command to show where that command's output ends. It is needed because a pipe to a live bash process never reports end-of-file. In this Python method, `self.process` is the long-lived bash process:

```python
def execute_command(self, command):
    sentinel = f"__CLAUDE_BASH_DONE_{uuid.uuid4().hex}__"
    self.process.stdin.write(f"{command}\necho {sentinel}\n")
    self.process.stdin.flush()

    output = []
    for line in self.process.stdout:
        if sentinel in line:
            break
        output.append(line)
    return "".join(output)
```

Each call generates a new sentinel, writes it after the command, flushes stdin, and reads until the marker appears.